Whether project instructions for Claude Code should reach a team, a monorepo or every project a person works on determines where the instruction file goes. Sharing with teammates calls for the root of the repository, a monorepo calls for parent directories, and coverage of all projects calls for the home folder. Anthropic's guide of November 25, 2025 lists these three placements for the CLAUDE.md file.